**Addepar MCP and the Household View of a Portfolio**

Addepar MCP is Addepar's connector for Claude, listed on the Claude marketplace under the line "Bring Addepar portfolio intelligence into Claude." MCP stands for Model Context Protocol, and the connector is the link that carries Addepar's portfolio data and intelligence into Claude. It is meant for investment professionals, who ask questions in plain language and receive answers grounded in their own firm's Addepar data.

A central idea in the connector's listing is the household. A household's wealth can be spread over several accounts and entities, and the Addepar MCP listing draws a contrast on this point with tools that analyze accounts in isolation. Addepar, the listing says, understands the ownership structures and relationships that connect a client's complete portfolio. According to the listing, that understanding allows Claude to provide a consolidated household view across accounts and entities, with both public and private investments included.

At the household level, the connector supports analysis of four things:

- holdings
- market value
- asset allocation
- performance

Alternative investments receive their own treatment. The connector helps users understand alternatives exposure across four items: capital calls, distributions, NAVs (net asset values) and unfunded commitments. A professional working in Claude can therefore ask about a household's asset allocation and also about its unfunded commitments, with both answers drawn from the firm's Addepar data.